Right after submitting, an applicant can tell from the page whether the application went through. A message that the organization isn't eligible yet signals that Anthropic's Verification Portal held it back, so no decision will come of it. This applies to companies that use Claude in a vendor's product and apply from the vendor's link for Enterprise Frontier Safeguards, which is in beta. When the submission has been sent, the page reads **In review** instead.